# Self-test: managed projects in Claude Desktop on 3P

These questions cover `managedProjects`, the managed-configuration key in Claude Desktop on 3P that supplies ready-made projects. It holds an array of objects and has been available since version 20.10192.0.

**Do all users share one project?**
No. Each user gets an individual copy, which they can change, archive, or delete.

**Which attributes can an entry omit?**
Only `description` (short text shown to users with the project) and `instructions` (what Claude is given in each task in the project). `id` and `name` are required, and `name` is what appears in the user's project list. All four are strings.

**Is `Sales_Team` a valid `id`?**
It is not. An `id` uses lowercase letters, digits and hyphens and must be unique in the list, so `sales-team` qualifies.

**What happens if an administrator replaces `sales-team` with `sales-team-2`?**
A new ID makes a new project. Users keep their copy of a project that was removed from the key.

**Why did an edit reach some users and not others?**
Later changes arrive only in copies that users haven't changed.

**Where does Claude find answers in Ask your org?**
It answers questions about the organization from the connectors that the user has turned on, matching claude.ai's project of that name.

**Does turning off `projectsEnabled` delete projects?**
No. That boolean ("Allow projects", since 4.4212.0) hides projects until it is on again. Their tasks and chats are listed ungrouped in the interval, and **Free up space** deletes old ones with the files Claude saved in them.